A small-business web page has two kinds of readers: the customer deciding whether to call, and the machine that may quote the page. Writing well for the first and being quoted accurately by the second often come down to the same work, more often than the search engine optimization (SEO) industry concedes. That view comes from the Content Rewrite guide (content_rewrite.md) in the seo-ai-visibility skill, part of the small-business plugin that Anthropic publishes in its anthropics/knowledge-work-plugins repository on GitHub.